A Go service asks Claude to summarize a long conversation and gets no summary back. One thing to examine is the output limit on that request. With on-demand compaction (Claude API beta, header `compact-2026-09-04`), thinking ahead of the summary and the summary itself draw on a single cap, and a call that hits the cap comes back without a summary. In Go and C# that cap is `MaxTokens`; Java and PHP call it `maxTokens`; in the API request itself it is `max_tokens`.